**Someone pasted an API key into a chat, so I cut it out of the saved history. Now Claude returns "The block is bound to a different conversation." Just turn on `drop_block`, right?**

Not in this case. Your edit changed content that sits before existing thinking blocks, so those blocks fail the Claude API's prefix check on models with preserved thinking, such as `claude-opus-5-6`. The beta setting `prefix_mismatch_behavior: "drop_block"` stops the error, but the thinking stays in your stored history. After removing a secret, personal data, or injected text, delete the invalid thinking yourself: the block the error names and each `thinking` and `redacted_thinking` block after it. Delete all of them if the history has `role: "system"` messages or two same-role messages in a row. Leave the other blocks alone and resend.